A real-estate listings site starts its agent runs with no spending limit. The developer plans an admin button that would attach a limit later, once a run looks longer than expected.

That button cannot work on Claude Managed Agents (beta). A budget, meaning the spending cap on a session, can't be added after the session is created. The amount has to be decided first and included in the creation request. In the Rust SDK, it goes in the `SessionCreateParams`:

```rust
let cap = BetaMonetaryAmount::builder().amount("2500").currency(BetaCurrency::Usd).build();
let params = SessionCreateParams::builder()
    .agent(&agent_id)
    .environment_id(&environment_id)
    .build()
    .budget(BetaManagedAgentsBudget::limit(cap));
let session = client.beta().sessions().create(params).await?;
```

Here `"2500"` is in cents, which makes the cap $25.00. The developer drops the button and puts the `.budget(...)` call in the function that starts every run, so each session begins with its cap in place.